**I've just been made admin of our self-hosted Claude Managed Agents server, and people want to use the browser console. What do I need to do so they can log in? Also, can I poke at it locally first?**

As administrator, you set up console sign-in once, in three steps:

1. Set up single sign-on, including the terminal login that lets developers log in from a terminal.
2. Serve the console over HTTPS.
3. Add the console's address to the application that you registered in your identity provider for the terminal login.

To check the result, open the console and sign in.

For a trial on one machine, you can skip that setup and use the mock sign-in provider that the release includes.